**`tool_results = []` belongs inside the `while` loop (Anthropic Python SDK)**

`tool_results` collects the outputs of all tools requested in one Claude response. It is created fresh on each pass of the agentic loop, the `while` loop that runs until Claude stops asking for tools:

```python
while response.stop_reason == "tool_use":
    tool_results = []
    for block in response.content:
        if block.type == "tool_use":
            result = run_tool(block.name, block.input)
            tool_results.append(
                {
                    "type": "tool_result",
                    "tool_use_id": block.id,
                    "content": json.dumps(result),
                }
            )
```

`run_tool` is your function that executes a tool by name. The rest of the pass appends to `messages` and sends the next request.